**Q: Setting up Claude Ship today. Should I just flip everything on across all our repos?**

Go slower than that. Pick one repository and turn on one agent at a time, in this order:

1. Code Review, which posts findings on GitHub pull requests
2. PR Steward, which pushes fixes (set the repository to **Manual (@claude steward)** at first)
3. Claude Approvals, which applies your approval policy (start in observe mode, which is billed)

The settings are at **Organization settings > Claude Ship**, and you need an Owner role or the Claude Ship Admin permission. Claude Ship is available on Team and Enterprise plans. Code Review is generally available, and the other two agents are in public beta.